**`refreshBefore` and its upper bound**

`refreshBefore` is the expiry that a server grants in response to `events/subscribe` under the MCP Events Extension proposal (SEP-3415, 2026-10-05). The grant SHOULD be less than or equal to the lifetime the client suggested in `ttlMs`. A longer grant would risk the server POSTing webhook events to an endpoint after the client expected to be gone. One exception is sanctioned: a server MAY raise an impractically short suggestion to its minimum TTL (time to live), which protects it from refresh storms.